**Who can redact a memory version on Google Cloud?**

Redacting a memory version on Claude Models on Google Cloud (Anthropic managed) is treated as a change to the memory store for access control. A developer who calls `POST /v1/memory_stores/{memory_store_id}/memory_versions/{memory_version_id}/redact` with only `roles/claude.viewer` is refused, while one granted `roles/claude.user` or `roles/claude.admin` is authorized. No dedicated redact permission appears among the memory store permissions; the route is checked against `memoryStores.update`.